**Per-team cost access cannot be expressed with a workspace ARN**

Suppose a team lead on Claude Platform on AWS should read analytics for only their own workspace. IAM cannot narrow the Usage and Cost Analytics API that way. Calling `GET /v1/organizations/analytics/usage` takes `ListAccountUsage`, and calling `GET /v1/organizations/analytics/cost` takes `ListAccountCost`. Each applies at account level with `Resource: "*"`, and naming a workspace ARN changes nothing. In CloudTrail, calls under these usage and cost actions count as Data events.